**What's the exact nesting for domain restrictions when creating a Claude Managed Agents agent with the Python SDK? I keep guessing at the structure.**

There are three levels. The `tools` argument of `client.beta.agents.create` is a list. It contains a toolset object of type `agent_toolset_20260401`, and that object has a `configs` list with an entry for each tool you configure. An entry identifies its tool through `name`, and the domain list sits beside that key.

```python
client = Anthropic()

agent = client.beta.agents.create(
    name="Research Agent",
    model="claude-opus-5-6",
    tools=[
        {
            "type": "agent_toolset_20260401",
            "configs": [
                {"name": "web_search", "allowed_domains": ["docs.example.com", "arxiv.org"]},
                {"name": "web_fetch", "blocked_domains": ["ads.example.com"]},
            ],
        }
    ],
)
```

This agent searches only `docs.example.com` and `arxiv.org`, and its fetch tool never reaches `ads.example.com`.